**Exit code 143 from Claude Code in print/SDK mode**

A Claude Code process in print/SDK mode may end with exit code 143 after terminating whatever commands it had running, while leaving no record of an interrupted turn and no synthetic tool denials. This is how it responds to a SIGTERM signal as of version 2.1.236, released on August 19, 2026. Earlier versions wrote those records before exiting; the exit code and the termination of commands were unchanged by the release.